**I've run programs for years, and I've always read Red as "we will miss this unless something big changes." Is that how the stakeholder-update skill in Anthropic's product-management plugin defines it too?**

That matches. The skill labels Red as Off Track within its Green/Yellow/Red status framework. A Red project is significantly behind plan, has a major blocker or risk without clear mitigation, and will miss its commitments unless there is significant intervention. The interventions it names are a scope cut, added resources or an extended timeline.

On timing, the skill says to use Red when you genuinely need help and not to wait until it is too late.